**Two mistakes in checking whether a task has finished**

One mistake is to wait for `terminated`: a Claude Managed Agents session (beta) reaches that status only through an unrecoverable error or archiving, never by finishing normally. The opposite mistake is to declare success as soon as the agent stops executing. At that point it could be expecting a user message or a tool confirmation, and a workflow run could still be open. Finished sessions and these waiting sessions all report the same status, `idle`.